A data-cleaning agent for a museum's catalog keeps trying to look things up online and getting nothing back. Searches return no results and fetches return no pages. The developer had restricted the agent's container to package registries and code hosts, and assumed the web tools ran under separate rules.

In Claude Managed Agents, an environment is where an agent's tools run, and its limited networking applies to web search and web fetch too. With no `allowed_hosts` set, both tools come back empty. Since the catalog job can do without the web, the fix is to switch both tools off. With the Anthropic Terraform provider (beta), this goes inside the `anthropic_beta_agent` resource, under the built-in toolset:

```hcl
tools = [
  {
    agent_toolset_20260401 = {
      configs = [
        { web_search = { enabled = false } },
        { web_fetch = { enabled = false } },
      ]
    }
  },
]
```

Each tool has its own entry in `configs`.